**Supported on `bedrock-mantle`, but not open access**

The product lead for a furniture retailer's shopping assistant has promised a move to Claude Sonnet 5.5 next sprint, assuming that any model AWS offers is available to the company's account. Claude in Amazon Bedrock (the `bedrock-mantle` endpoint) does support that model, but Amazon Bedrock sets access criteria individually, and four supported models in this group are not marked open:

- Claude Opus 5.5: `anthropic.claude-opus-5-5`
- Claude Opus 5: `anthropic.claude-opus-5`
- Claude Sonnet 5.5: `anthropic.claude-sonnet-5-5`
- Claude Haiku 5.5: `anthropic.claude-haiku-5-5`

Before scheduling the switch, the team should read the criteria under Amazon Bedrock model access in the AWS console (`https://console.aws.amazon.com/bedrock/home#/modelaccess`). If they need an open model in the meantime, Claude Sonnet 5 (`anthropic.claude-sonnet-5`) is open to all Amazon Bedrock customers.